**Q: I heard that companies building an MCP server for Claude usually release a plugin too. Is that right, or is it overkill?**

That matches what Anthropic's build-mcp-server skill says. The skill, the entry point of the mcp-server-dev plugin, tells Claude to recommend that the developer also ship a plugin wrapping the MCP server with skills, and it notes that "most partners ship both." This recommendation is the fourth and final step of Phase 6, "Test in Claude and publish", coming after testing, the pre-submission checklist and submission to the Anthropic Directory. The skill links to https://claude.com/docs/connectors/building/what-to-build for this step.